**Annotated code: the `send` helper in the Managed Agents reference tool loop (TypeScript)**

The reference custom tool loop for Claude Managed Agents delivers tool results and approval decisions through one function:

```typescript
import { setTimeout as sleep } from "node:timers/promises";

const sessions = client.withOptions({ maxRetries: 10 }).beta.sessions;

async function send(
  event: Anthropic.Beta.Sessions.BetaManagedAgentsEventParams,
  signal: AbortSignal
) {
  while (true) {
    try {
      await sessions.events.send(session.id, { events: [event] }, { signal });
      return;
    } catch (error) {
      if (signal.aborted || !(error instanceof Anthropic.APIError)) throw error;
      const status = error.status ?? 500;
      if (status === 401 || status === 403) throw error;
      if (status < 500 && ![408, 409, 429].includes(status)) {
        // A retry can't change this answer. For example, the session was archived.
        console.log(`Send refused, so dropping it: ${error}`);
        return;
      }
      console.log(`Send failed, retrying in 10 seconds: ${error}`);
      await sleep(10_000, undefined, { signal });
    }
  }
}
```

**Three outcomes for a failure.** An aborted signal, an error that is not an `Anthropic.APIError`, or a 401 or 403 is rethrown. Other statuses below 500 are logged and dropped, apart from 408, 409 and 429. Those three, statuses of 500 and up, and API errors without a status are retried after 10 seconds.

**How this differs from the simpler loop.** The shorter streaming example halts on a failed send or a tool error. The reference loop retries, and it works on several calls side by side.

**What the helper does not track.** Nothing in `send` stores where a call stands. The loop takes each call's state from the session's own events, which lets it reconnect after a dropped stream or carry on after the process restarts.

**Sends from elsewhere.** An event need not pass through this function to matter. When a `user.tool_confirmation`, the event that approves or refuses a call, is processed with the result `allow`, any approval prompt still open for that call ends, whichever client sent it.